The NIH/FDA clinical trial protocol template in the clinical-trial-protocol skill from Anthropic's healthcare repository says that each site, both clinical and laboratory, should have standard operating procedures (SOPs) for quality management. These describe how data and, when applicable, biological specimens will be evaluated for compliance with the protocol, ethical standards, regulatory compliance, and accuracy in relation to source documents. They also identify the documents to be reviewed, who is responsible, and how often reviews occur. Example documents are case report forms (CRFs), clinic notes, product accountability records, specimen tracking logs, questionnaires, and audio or video recordings.